**What counts as approving again in Linked billing (Claude Platform OAuth, beta)**

Approving again is the case where your app sends a customer to the approval page for a user profile that already has a connection to their Claude organization. In Linked billing, a beta feature of Claude Platform, the code exchange that follows has no single fixed result. Two inputs decide it: the scopes that the existing connection holds and the scopes of the new approval. The exchange can return the same connection ID with a new access token, return `invalid_grant`, or replace the connection with a new one.